**Q: Is it true the Claude Duet team uses Claude Duet to build it?**

Yes. In its announcement of Claude Duet, the app in which Claude works as a proactive agent, Anthropic said the team behind the product uses it to build the product. The example Anthropic gave is Karan Ahuja, who leads the Claude Duet team. He works with Claude Duet to schedule user interviews, he has it partner with him on prototypes, and he even uses it to ship code. His uses run from administrative work like scheduling to complex work like prototyping, both of which Anthropic lists among the tasks Claude Duet accepts.